`BetaMessageBatchIndividualResponse`, the beta type for one line of Message Batch results in the Claude API, has two fields. The first, `custom_id`, is a string that identifies the request. The second, `result`, is a `BetaMessageBatchResult` holding the processing result. That result contains a Message output if processing was successful, an error response if processing failed, or the reason processing was not attempted, such as cancellation or expiration. A line for an expired request has this shape:

```json
{"custom_id": "request-1", "result": {"type": "expired"}}
```